Staff at an architecture firm chat with Claude every day under an Enterprise plan bought through AWS Marketplace. A developer tasked with a drawing-register bot figures the same purchase is the platform to program against.

Claude Enterprise procured through AWS Marketplace is a claude.ai plan, meaning the Claude chat product, and it is not an API platform. It is managed at claude.ai, and its account and migration behavior differ from those of Claude Platform on AWS. The Claude Help Center at https://support.claude.com covers it.

The bot needs an API offering. Claude Platform on AWS is the Claude API platform billed through AWS Marketplace and managed in the Claude Console and the AWS Console. A direct Anthropic account is another route: such accounts cover the first-party Claude API and claude.ai plans billed by Anthropic, managed in the Claude Console and at claude.ai.